**`workspaces.members.add()`, `update()`, and `remove()`**

Under `client.beta.organization.workspaces.members`, the Anthropic Python SDK (`anthropic>=1.1.0`) wraps the Admin API's workspace membership calls for a Claude Console organization. `members.add()` puts a user into a workspace with a workspace role. `members.update()` changes that role later. `members.remove()` takes the person out of the workspace and leaves their organization membership as it was. These calls need an admin credential. In the example, `teammate` is a user record and `workspace` is the target workspace.

```python
client.beta.organization.workspaces.members.add(
    workspace.id, user_id=teammate.id, workspace_role="workspace_developer"
)
```